**Q: Here's my worry. Say my chats are used to improve Claude and some personal detail is in there. Is there anything to keep it out of Claude's answers later?**

There is a safeguard aimed at outputs. Anthropic's research in post-training techniques helps minimize the amount of personal data included in what Claude produces. It is one of the protections for Claude Free, Pro and Max users (and Claude Code with those accounts) who allow their data to help improve Claude, and it comes in addition to tools that filter or obfuscate sensitive data in the shared chats. The stated effect is to minimize personal data in outputs, and Anthropic continues to recommend being thoughtful about sharing highly sensitive details such as an SSN, health records or passwords.